A project ID that starts with `chan_`, or an `is_coordinated` value of `true`, marks a project in Compliance API results as part of the new projects experience (beta, Claude Enterprise organizations). Sessions of those projects show up in the remote session endpoints. To list the sessions of particular projects, name them in a filter on the remote session list. That filter accepts no IDs other than those of new-experience projects, and it is called `project_ids[]`.